Some tools have to create user namespaces in order to work: the sandboxes built into Chromium and Electron, a bubblewrap nested inside the sandbox, and the `unshare` command. For sandboxed commands on Linux and WSL2, Claude Code v2.1.305 and later can permit this through the Boolean key `sandbox.allowNestedUserNamespaces`, which is `false` unless you change it. The permission has a security cost, because `true` makes Bash sandboxing looser and code started by a sandboxed command may end up executing outside the sandbox.